Endpoint paths in the Zoom AI Companion API, such as `/aic/users/{userId}/conversation_archive`, are written without a host, so a full request address needs a prefix in front of them. The Zoom plugin for Claude, published under `partner-built/zoom-plugin` in Anthropic's knowledge-work-plugins repository, records that prefix in its rest-api reference for AI Companion. The base URL it lists is `https://api.zoom.us/v2`.